An on-call engineer sees a nightly job hitting Snowflake's HTTP interface again and again, getting status `422` every time. He starts inspecting the headers and JSON, assuming the request is malformed.

He is looking in the wrong place. The Snowflake SQL API v2 uses `422 Unprocessable Entity` for SQL-level failures, as the reference in the snowflake-api skill of Anthropic's claude-tag-plugins repository points out. Examples are a syntax error, an object that is not found, or permission denied on a table. The HTTP request was well-formed, but the statement itself failed.

In a `422` response, `data` is absent and the error is carried in `code`, `sqlState` and `message`. The reference advises reading `message` and `sqlState` instead of retrying blindly, so the job should surface those fields rather than loop.